The "Email updates from Anthropic" setting on Claude Enterprise plans controls emails about new features, tips, and occasional offers, and it has no effect on product notifications. Those are separate and include invitations to join the organization, a colleague sharing a project, comments on an artifact, seat updates, and answers to requests a member made. An organization that wants to ask about turning off some product notifications contacts the support team.